**Q: I was browsing anthropics/sandbox-runtime on GitHub and found a private key, `ca.key`, sitting in `test/fixtures/tls-terminate/`. Somebody leaked that by accident, right?**

No, that key was committed on purpose. The files `ca.crt` and `ca.key` in `test/fixtures/tls-terminate/` make up the tlsTerminate test fixture CA, a self-signed certificate authority (CA) meant only for testing. The test file `test/sandbox/mitm-ca.test.ts` uses it.

The fixture's README in the sandbox-runtime repository says plainly that the private key is intentionally committed, and it attaches two conditions: the key is never used outside the test suite, and it "must never be trusted by anything." Treat the pair purely as test data for the Anthropic Sandbox Runtime (`srt`).